The recruiting team's Slack channel has used barely half of its monthly Claude allowance, yet Claude has begun turning down new requests there. The team's coordinator assumes it's a bug.

More likely the company as a whole has hit its ceiling. With Claude Tag, Claude's Slack presence on Team and Enterprise plans, channel spend counts toward two limits at once: the organization-wide limit and the channel's own. Claude Tag declines new work in a channel when either one is reached, so a channel with room left still stops when the organization runs out.

Both figures are on the Usage page, and the coordinator can ask an Owner to raise the limit or add to the usage balance. Moving the request to a group direct message is no way around it. Group DM work counts the same way, with the default limit for channels applying to each group DM.